**Forum thread: "My KMS key isn't offered in the Claude Console"**

> Our organization is on Claude Platform on AWS (the sidebar says **Account managed by AWS**). A colleague made an AWS KMS key for customer-managed encryption keys (CMEK). At first I couldn't find anywhere to add it, and now the key isn't in the picker. Can I paste the ARN of its alias, `anthropic-cmek`?

**Accepted answer**

Both CMEK steps in the Console happen on the Data retention page, `platform.claude.com/data-controls/retention`, and the dropdown menu at the top is what to check first. If **Encryption keys** is missing, select **Organization** there. Later you select a workspace in the same dropdown and attach the key under **Encryption key**, a step that is permanent.

An unlisted key doesn't block you. Click **Add key**, type a **Display name**, and go to **KMS key ARN**. Instead of selecting from the list, click **Enter ARN manually**, paste the ARN and click **Add**. Picking from the list is optional and needs `kms:ListKeys` and `kms:DescribeKey` on the IAM principal you signed in with.

The alias ARN won't work, because Anthropic rejects alias ARNs. Ask your colleague to open the key under **Customer managed keys** in the KMS console and copy the key's own ARN. Have them confirm that it is a single-Region key too, since multi-Region keys are rejected as well.

**Follow-up from the asker**

> Can I skip the Console next time?

Yes. Adding and attaching a key can be scripted with the endpoints listed in the IAM actions reference for Claude Platform on AWS.